**The Claude Code trust prompt in VS Code**

The Claude Code trust prompt is a question that the Claude Code extension for VS Code asks before the first session in a folder you haven't trusted. It was added in version 2.1.323 on November 12, 2026. Declining the prompt leaves the folder's settings and its MCP (Model Context Protocol) servers unused.